Continuation responses on the Claude API, the replies to requests that resume a `pause_turn` (a pause of the server-side tool loop), contain new content only. Searches, results and text from earlier paused responses are not repeated in them. Every paused response must therefore remain in `messages`, in the order it was received. A request that omits one loses the work it held and can return a 400 error.